**Q: I assume setting `allowLocalBinding` to true in srt lets my Linux sandbox reach servers on the host's localhost?**

It doesn't: on Linux the setting is ignored. There the sandbox has its own network namespace, whose loopback is always usable and is not the host's.

`network.allowLocalBinding` in Anthropic Sandbox Runtime (srt) is a boolean, false by default, that lets sandboxed commands use local ports directly on the other two platforms. On macOS they can bind and accept on any local port and connect to `localhost` on any port. On Windows they can connect to loopback addresses on any TCP or UDP port, and the setting is part of the machine-wide install.